`builder()` and `build()` construct the types that have several required fields in the beta Anthropic Rust SDK for the Claude API. Optional fields work differently: every one of them has a setter named after the field. On message params, for instance, the optional `system` field is set like this:

```rust
let params = params.system("Be brief.");
```

Writing one of these SDK types as a struct literal is not an alternative, because such code does not compile.